To find where content really begins on a PowerPoint layout, python-pptx code can test each placeholder `ph` for type 7, the OBJECT type, and read its top position in inches.

```python
if ph.placeholder_format.type == 7:  # OBJECT type
    top = ph.top / 914400
```

Two other numbers round out the set: 1 stands for TITLE and 2 stands for BODY. These numeric identifiers and the check above are used by ppt-template-creator, the skill in Anthropic's anthropics/financial-services GitHub repository that makes reusable skills from PowerPoint templates.